**Reading the Numbers in Anthropic's Campfire Case Study**

Anthropic's case study of Campfire, an accounting software provider that builds on Claude, contains five main figures. Each describes a different group or a different kind of work.

**Three days.** Campfire's customers reduced their monthly close times by three days per month. This is an average, and the monthly close is the process of finalizing the books for a month.

**90%.** Customers cut the time they spent on bank reconciliation by this share. The related feature is Campfire's automated bank reconciliation, which uses Claude to parse bank statements and identify discrepancies.

**50%.** Customers cut the time they spent on reporting in half.

**80%.** This figure comes from a single customer. That person, moved to tears, called the bank reconciliation functionality "life-changing" and noted that it eliminated work that had previously taken up 80% of their bandwidth. The 80% and 90% figures both concern bank reconciliation but measure different things: the first is one customer's former share of bandwidth, and the second is the reduction in reconciliation time reported for Campfire's customers.

**100%.** This figure describes Campfire's own staff. The entire engineering team uses Claude to accelerate feature development and deployment.

Campfire also uses Claude for intelligent data integration, which merges external data with Campfire records for tasks like budget vs. actual analysis. The case study attaches no separate figure to that capability.